Someone who wants to build a web or native mobile app from Claude, without separately arranging a database, user accounts or hosting, can add a marketplace plugin that includes all three. Its listing also says that each part of the app can be viewed and altered visually. That plugin is Bubble, which appears among the plugins in the Claude marketplace.